chatgpt-ads is an item in the AdWhispr Ads & Marketing Agent plugin, listed in the Claude marketplace. It launches and manages ChatGPT ads, also called OpenAI Ads, from chat. The listing describes these as chat-card ads with context-hint targeting inside ChatGPT. It is meant for cases such as a user wanting to advertise on ChatGPT or run OpenAI ads.